When only a few chosen people should see a Claude conversation, the fitting option is to share the chat with specific people, inviting each of them by email. A public link works differently: whoever ends up with it, including someone it was forwarded to, can open the snapshot of the chat. Team and Enterprise users can't create public shares at all.